**Q: Ever since IT changed some Claude Code policy on our Windows laptops, really long Bash commands die with `unexpected EOF while looking for matching`. The command looks fine to me! What's going on?**

Check whether your admins set the managed setting `disableWindowsBashCommandSplit` to `true` (available in Claude Code v2.1.319 or later). It stops Claude Code from splitting a long command into multiple arguments on the Git Bash command line, and without that split the command can be truncated.

Truncation can affect Bash commands of about 7,000 characters or more, and also shorter commands that contain many quotes. A cut-off command usually fails with a syntax error in the Bash tool's output, and your message is a typical example. To get past it, ask Claude to break the long command into shorter commands.